**Can I run the MCP tunnel image build from my existing ops folder? It has some certs and keys in it already.**

Start from an empty directory instead. To make a Claude Enterprise MCP tunnel image trust a TLS-intercepting forward proxy, put two files there. The first is `forward-proxy-ca.crt`, the proxy's CA certificate in PEM format, containing no private key and no other CA. The second is this Dockerfile:

```dockerfile
# check=skip=InvalidDefaultArgInFrom
ARG IMAGE
FROM ${IMAGE}
COPY --chmod=644 forward-proxy-ca.crt /etc/ssl/certs/forward-proxy-ca.crt
```

It takes the base image from the `IMAGE` argument and copies the certificate into `/etc/ssl/certs` with mode 644. Your network team supplies the certificate.